A developer who maintains an invoice-parsing service in Go has been asked to get onto the newer Claude API version. She installs the latest minor release of the Anthropic Go SDK within her existing major version and expects that to finish the job.

That update doesn't move her to a new API version. The Anthropic Go SDK ties requests to the API version that was current when the SDK's major version came out, so the way to a new API version is an upgrade to a new major version of the SDK.

Her target is API version `2026-10-21`, which SDK version 2.0.0 is the first to use. She installs the version 2 module:

```bash
go get github.com/anthropics/anthropic-sdk-go/v2
```

She then changes her imports to that module path and confirms that her toolchain meets the library's requirement of Go 1.25+.